Prompts, responses and tool results are sent to Anthropic for inference even when an organization runs Claude Code on its own compute, and those tool results can contain code that Claude reads. A transcript of the session is stored too, which allows the session to be resumed from any surface. What remains on infrastructure the organization provisions are repository checkouts, build artifacts, secrets and files created or modified during a session. This is how data is divided in Claude Code self-hosted environments.